At an e-commerce company, a catalog-cleanup agent runs on Kubernetes, and the container registry has a tidy-up script that deletes the previous images once new ones are pushed. A developer preparing an update wonders whether the script is safe to leave on.

It isn't safe for one image in particular. When upgrading self-hosted Claude Managed Agents on Kubernetes, the old sandbox image has to stay in the registry, because some existing sessions keep using it after the upgrade. The other old images are worth keeping too, since they are part of what a rollback needs.

For the new side, the developer extracts the new release's archive, builds the images from it and pushes them to the registry. The images are tagged with the new archive's release number, which is 0.20.0 for an upgrade to that release. This work happens before the maintenance window.